`managed-mcp.json`, the file administrators deploy to give Claude Code a fixed set of MCP servers, stops users from adding their own. While it is present, `claude mcp add` fails with this error:

```
Cannot add MCP server: enterprise MCP configuration is active and has exclusive control over MCP servers
```

The file may also take effect in the middle of an open terminal session. In that case Claude Code displays a notice whose opening words are `Your organization now manages MCP servers on this computer`.